**Finding a model name that Claude Code will accept**

An alias may be supported only by a Claude Code version newer than the one installed. Two ways around that are updating with `claude update` and giving the model's full ID in place of the alias, although the server may enforce a minimum Claude Code version for the model regardless. To see valid names, enter `/model` without an argument; the picker shows the models your account can use, and the alias or ID shown there is what to pass. These steps resolve the "is not a recognized model id" error.